At a landscaping company, Omar is the only developer, and he is defining types for an assistant's stored notes about client gardens. His first question is what a command to start a new file has to contain.

In the beta Messages API of the Claude Platform, the memory tool's `create` command is `BetaMemoryTool20250818CreateCommand`. Besides the command type identifier `command: "create"`, it has two string fields. `path` says where the file should be created, and `file_text` is the content to write to the file.

```json
{
  "command": "create",
  "path": "<path for the new file>",
  "file_text": "Client prefers native shrubs."
}
```

Neither `path` nor `file_text` is marked optional, so Omar's type definition treats both as required strings. The location and the contents travel together in this single command.